**Extending Claude Code from marketplaces**

Adding custom commands, agents, hooks or MCP servers to Claude Code from a marketplace became possible in version 2.0.12. Management happens through slash commands: `/plugin install`, `/plugin enable/disable` and `/plugin marketplace`. Anyone who wants to confirm that a plugin's structure and configuration are valid runs a separate command:

```
/plugin validate
```

The Claude Code changelog announced this feature set under the heading "Plugin System Released", and its documentation was published at https://code.claude.com/docs/en/plugins.